**Telemetry variables committed to a repository do nothing**

Jun leads a five-person backend team and wanted everyone's Claude Code usage on one dashboard. He committed the exporter variables to the project's `.claude/settings.json`, expecting each clone to start reporting. No data came in.

Claude Code ignores OpenTelemetry exporter variables in a repository's `.claude/settings.json` and `.claude/settings.local.json`. As a result, a repository can't use them to turn telemetry on, choose where it goes, or capture content. Moving the lines to the local file would not help Jun, since both files are treated the same way.

He has working alternatives. An administrator can set the variables in managed settings, or each developer can set them in their shell or in `~/.claude/settings.json`. A repository keeps one ability: it can turn a signal off by setting its exporter selector to `none`, unless managed settings, a `--settings` file, or the launch environment sets that variable.